An ordinary-text decline is a Claude API answer in which the model says in its own reply that it won't help. It differs from a classifier refusal, where a safety classifier ends the response and `stop_reason` is set to `refusal`. The distinction matters for fallback, the retry of a request on another model: a decline written in ordinary text doesn't trigger it.